An on-call engineer is facing errors on a live service late at night and considers setting an agent to retry the problem over and over. A designer on the same team is thinking of doing likewise to choose between two navigation layouts.

Both uses fall on the list of work that the Ralph Loop plugin's help command says Ralph is not good for. Ralph Loop is a Claude Code plugin in anthropics/claude-plugins-official that feeds Claude the same prompt repeatedly until completion. The help command advises against it for tasks requiring human judgment or design decisions, one-shot operations, tasks with unclear success criteria, and debugging production issues. For the live outage, it says to use targeted debugging instead. The layout choice is a design decision, which the list also excludes.